**Q: Why does a design system in Claude Desktop on 3P have both `tokens.json` and `tokens.css`? They look redundant.**

They carry the same values in two forms. In Claude Desktop on third-party (3P), `tokens.json` lists your exact colors, text styles, spacing, and corner radius, each with a name and a note on when to use it. `tokens.css` expresses those values as a stylesheet and also loads your fonts in designs:

```css
:root {
  --brand: #0b5fff;
  --font-sans: "Acme Sans", Arial, sans-serif;
}
.body {
  font-family: var(--font-sans);
  font-size: 16px;
  line-height: 24px;
  font-weight: 400;
}
@font-face {
  font-family: "Acme Sans";
  src: url("fonts/AcmeSans-Regular.woff2") format("woff2");
  font-weight: 400;
}
```

When you edit `tokens.json`, repeat the change in `tokens.css`. One exception: in 6.6395.0 or later, for a folder added in Settings, Claude Desktop can generate `tokens.css` from `tokens.json`. Plugins must always include it.